**Q: I'm getting "version `Qt_5.15' not found" with the Zoom Video SDK on Linux. This machine already had Qt5 installed, so I suspect it's clashing with the SDK's copy. Am I on the right track?**

Yes. The Qt5 dependencies guide in the partner-built Zoom plugin gives the cause of this error as system Qt5 conflicting with the SDK's bundled Qt5. Its fix has three parts:

1. Remove system Qt5 from the path.
2. Ensure the SDK's Qt5 libraries are found first.
3. Set RPATH, the run-time library search path, correctly in CMake.

For the third part, the guide's CMake configuration sets both `BUILD_RPATH` and `INSTALL_RPATH` to `"${CMAKE_SOURCE_DIR}/lib/zoom_video_sdk"`. The guide also warns that the Zoom SDK requires its bundled Qt5 libraries and that system Qt5 should not be installed.